The manager of a museum audio-guide project asks how many seconds three proposed changes will save in the tool that drafts exhibit scripts with the Claude API. The developer has read the code carefully but has timed nothing.

Figures in seconds come only from actual timing. A change that has not been timed is sized as largest, medium or small, so that an estimate does not look like a measurement. The developer's reply could read:

- Cache the long style guide sent on every call: largest
- Constrain the shape of the output: medium
- Trim unused input: small

Seconds can be filled in after a timed run, which is billed and needs approval. That run times the current setup beside the change, on the same tasks and from the same client, because latency varies with traffic load and time of day.